**DataGrail in the Claude Marketplace**

DataGrail appears among the plugins in the Claude marketplace under the tagline "Secure, production-ready AI orchestration for privacy." Its page carries an "Add to Claude" link.

The plugin's purpose is to automate privacy operations tasks, meaning the recurring work of running a privacy program. Two such tasks are named as examples: data subject reporting, and syncing ticket status information into other project tools. The list is presented as open-ended, so these two are illustrations and not the full set. The automation runs through agentic workflows within Claude, that is, workflows in which Claude uses tools to carry out the steps of a task. In DataGrail's words, the effect is to transform privacy into "a connected, high-impact operational system."

DataGrail's listing also makes claims about how the product is built. It calls the design a "No-Compromise" architecture and attaches three assurances to that name. The first is single-tenant isolation. The second is human-governed actions. The third is zero training on customer data. These are the listing's own statements about the product.

A plugin's tools are the named operations it makes available, and DataGrail lists 24 of them. Judging by their names, they cover integrations, cookies and consent, privacy requests and tickets, assessments, inventory and risks. Examples include `fetch_integration_errors`, `get_banner_status`, `search_tickets` and `search_risks`.